Take an overnight batch job on Claude Managed Agents, started from Python with no operator present. Its agent uses the `auto` permission policy, so a tool call may stop and wait for the application's approval. It can be tempting to keep the job moving by approving each pause automatically, but answering `allow` to all paused calls is never correct handling. For an unattended run like this one, the event-handling code should respond with `deny`.